**Which processor type to build for**

Amara's company is moving some Fargate services to Graviton processors. She is about to build the container for Claude apps gateway, the private endpoint linking Claude Code users to Amazon Bedrock, and is unsure which binary and build target to choose.

The image's platform must match the ECS task definition. Anthropic's AWS example, a working example rather than a supported production deployment, runs `linux/amd64`. For that, she places the `linux-x64` glibc binary at `./claude` in the build context and runs:

```bash
docker build --platform=linux/amd64 \
  -t "${ACCOUNT_ID}.dkr.ecr.${AWS_REGION}.amazonaws.com/claude-gateway:<version>" .
```

The example task definition pairs this with `"cpuArchitecture": "X86_64"`. Fargate on ARM64 (Graviton) requires three changes together: build for `linux/arm64`, use the `linux-arm64` binary, and set `cpuArchitecture` to `ARM64` in the task definition. Amara picks Graviton and makes all three.